Code tab sessions in third-party (3P) deployments of Claude Desktop gained several conversation features in v3.1623.0 (2026-10-20). The release added Claude's plan, a next-step box at the end of a turn, and suggested next actions. It also added `/btw` side chats in a pane, and it showed permission requests, questions and suggested tasks in the conversation itself.